**Are plugin server sign-ins encrypted on the device?**

*I've always assumed that a desktop app keeps OAuth sign-ins encrypted. That's true for the MCP servers that plugins bring to Claude Desktop on 3P, right? Our fleet is Windows laptops plus a few Linux machines.*

Not on those platforms. On Windows and Linux, Claude Desktop on 3P stores sign-ins to plugin MCP servers, the remote servers a plugin declares in its `.mcp.json`, in a file that isn't encrypted. Blocking a server or removing its plugin doesn't clear them either: existing sign-ins stay on users' devices and aren't revoked. A user can remove a sign-in made outside Code by clicking **Disconnect** on the server's page under **Plugins**.